When the clinic was first set up, Aaron chose to have student work pass through a formal queue. Now he is writing settings for the housing practice and asks whether loosening a few reviews there switches off the queue.

It does not. In the legal-clinic plugin of Anthropic's claude-for-legal repository, the supervision model is set at cold-start setup, the initial plugin-wide configuration, and is one of three: formal queue, configurable flags or lighter-touch. A practice-area guide written by `/legal-clinic:build-guide` does not override that choice.

The guide contains review gates, which say which work products need the supervisor's review. Those gates refine the supervision model for one practice area and don't replace it. Aaron's housing gates adjust how his model applies to housing matters, while the formal queue he picked at setup remains the clinic's model.